Carlos, a newly licensed advisor, asks Claude for a read on a couple's private investments, then realizes he wants more: how far their stocks, bonds and everything else have moved from target, and prep for bringing them back in line.

The alts-brief skill in Claude for Financial Advisors, Anthropic's plugin for Claude Cowork, covers the alternatives sleeve specifically, meaning the part of the portfolio held in alternative investments. A full multi-asset-class drift review and rebalance prep belongs to a different skill, portfolio-rebalance-review, which Carlos runs with:

```
/portfolio-rebalance-review
```

Whenever the advisor wants the whole household picture rather than just alts, or the request reads that way, alts-brief tells Claude to say in the brief that it covers alts only and to point at `/portfolio-rebalance-review`. Carlos gets the alts brief along with that pointer.